Hana is tired of clicking "Update" each time her team merges a plugin change, so she turns on "Sync automatically" for her organization's GitHub-synced plugin marketplace in Claude (Team and Enterprise plans). Manual updates have always worked, but the toggle returns "Cannot access repository. Ensure the repository exists and the Claude GitHub App is installed."

Enabling automatic sync creates a webhook, which explains the two likely causes. Hana may lack admin access to the repository through her personal GitHub connection. A repository admin can enable the toggle instead, or her GitHub access can be upgraded.

The other possibility is an unapproved permission on an older installation of the Claude GitHub App, where GitHub shows "Claude is requesting updated permissions." A repository or organization admin has to approve the Webhooks (Read & Write) permission on that installation.